**Q: I put my workspace's name, "Production", in the `anthropic-workspace-id` header and the Claude API returned a 400. Why?**

That header takes a workspace ID, and a display name isn't one. Whenever the value isn't a valid workspace ID, the Claude API answers with a 400 `invalid_request_error` and the message `anthropic-workspace-id header must be a valid workspace ID.` A workspace ID looks like `wrkspc_01AbCdEfGhJkLmNpQrStUvWx`. Copy yours from the **ID** column on the Workspaces page in the Claude Console (`platform.claude.com/settings/workspaces`), or get it from List Workspaces in the Admin API, then resend the request with that value in the header.